**Limiting the wait for a managed MCP server to start in Claude Desktop**

How long Claude Desktop waits for a managed MCP (Model Context Protocol) server to come up and list its tools can be capped by an administrator. The cap is a whole number of seconds, written on the server's own entry in managed configuration. It became available with the 2026-07-07 release, v1.19367.0, under the subfield name `startupTimeoutSec`, whose full path is `managedMcpServers[].startupTimeoutSec`.